A usage tier determines which limits apply to an organization on the Claude API. Placement on a tier is automatic, and it rests on two things: the organization's usage history and its account standing. The assignment can change. As an organization keeps using the API over time, it can move up to a higher tier, whose limits then apply to it.